A code between 6001 and 6005 from the Zoom Video SDK for Windows concerns sharing. The value 6001 stands for `ZoomVideoSDKErrors_Session_Share_Error` and 6002 for `ZoomVideoSDKErrors_Session_Share_Module_Not_Ready`. Code 6003 is `ZoomVideoSDKErrors_Session_Share_You_Are_Not_Sharing`, 6004 is `ZoomVideoSDKErrors_Session_Share_Type_Is_Not_Support`, and 6005 is `ZoomVideoSDKErrors_Session_Share_Internal_Error`. The partner-built Zoom plugin in anthropics/knowledge-work-plugins lists these five under the comment "Share errors" in the `ZoomVideoSDKErrors` enum.